**Why older secrets remain in the database**

Suppose an operator of self-hosted Claude Managed Agents changes where vault credential secrets are kept and then notices that the database still holds the earlier ones. This is the expected behavior: secrets that the server already stored are left where they are. Only vault credentials created afterward have their secrets kept outside the database. The component that receives those new secrets is the secret manager, which the server uses only if you configure one.